# How to Manage an External Key Config in Anthropic's Organization API

Anthropic's beta Organization API has six endpoints for external key configs, all under `/v1/organizations/external_keys`. The steps below follow one config from creation to deletion. In each path, `{external_key_id}` stands for the config's ID.

**1. Create the config.** Call Create External Key. The resulting config is owned by the caller's organization.

```
POST /v1/organizations/external_keys
```

**2. Validate it.** Validate External Key checks the config against the customer's KMS (key management service).

```
POST /v1/organizations/external_keys/{external_key_id}/validate
```

**3. Look it up.** List External Keys returns the external key configs in the caller's organization. When you know the ID, Get External Key retrieves that single config.

```
GET /v1/organizations/external_keys
GET /v1/organizations/external_keys/{external_key_id}
```

**4. Change it.** Update External Key performs a partial update. Any field that you omit from the request is left unchanged, so you can send only the fields that you want to alter. This endpoint uses the `POST` method on the config's own path.

```
POST /v1/organizations/external_keys/{external_key_id}
```

**5. Delete it.** When the config is no longer wanted, call Delete External Key.

```
DELETE /v1/organizations/external_keys/{external_key_id}
```

Get, update and delete all share the path `/v1/organizations/external_keys/{external_key_id}`, so the HTTP method alone decides which one runs: `GET` retrieves the config, `POST` partially updates it, and `DELETE` deletes it.